`ca.crt` and `ca.key` from an earlier "Your own CA" setup can serve another Helm install of the same Claude Enterprise MCP tunnel. "Your own CA" is the option in which you create the certificate authority (CA) and give it to the setup component. Reuse has three conditions: you created the CA for this option, it's active on the tunnel, and setup hasn't refused it. Several clusters that share one CA are an example. When the conditions hold, skip creating a CA and skip adding it to the tunnel, and go on to give both files to the setup component.